**To keep history tidy in my async tool loop, I save only the text and tool calls from Claude's replies. Any harm?**

Save everything instead. A response from the Claude Messages API can contain thinking blocks, so a loop for async tools (slow calls whose results you send later) should put each response's whole `content` into `messages`. Anthropic's reference Python loop stores responses this way.

What you display is a separate matter. The reference loop prints only `text` blocks, which means that any text coming back as a `thinking` block never appears on screen. Keep that in mind if you copy its printing code. The loop also doesn't set the `thinking` parameter, so adding it is up to you.